A run log of the Claude Security Plugin's GitHub Action records which host its model requests may reach, so the log can confirm the provider a scan used. After the scan finishes, pass the run's ID to the GitHub CLI and filter the output for the `ALLOWED:` entry. The command prints the one host that model requests can reach.

```bash
gh run view RUN_ID --log | grep -oE 'ALLOWED: [a-z0-9.-]+:[0-9]+'
```